Weeks into an internal agent project that still is not live, a team lead wants to know whether a hosted service has ever shortened that timeline for anyone. Pendo says it did. Asked how quickly Claude Managed Agents got Pendo to production, Chief AI Officer Zain Lakhani answered about three days: "Three days versus months of trying to build it ourselves." He tied this to what the service, Anthropic's suite of APIs for building and deploying cloud-hosted agents, provides. Session management, shared memory and sandboxing were things Pendo had been asking for, and all three were gaps it previously had to fill on its own. The three-day figure is Lakhani's account of Pendo's own project, the Novus usability product.